**`setPublisherModelConfig`: full request and scope**

`setPublisherModelConfig` is a Google call whose scope is one Claude model at one endpoint in one project. With the body below, it turns off Google's data retention and data sharing. A platform preparing Enterprise Frontier Safeguards (EFS, beta) repeats it wherever either setting is on, filling in `HOST` and `LOCATION` (for example `aiplatform.us.rep.googleapis.com` and `us`). Cyber Verification Program users ask their account team first.

```bash
curl "https://HOST/v1beta1/projects/PROJECT_ID/locations/LOCATION/publishers/anthropic/models/MODEL:setPublisherModelConfig" \
  -H "Authorization: Bearer $(gcloud auth print-access-token)" \
  -H "content-type: application/json" \
  -d '{
    "publisherModelConfig": {
      "claudeFeatureConfig": {"advancedAiEnabled": false},
      "dataSharingEnabledProvider": "MODEL_PROVIDER_UNSPECIFIED"
    },
    "updateMask": "claudeFeatureConfig.advancedAiEnabled,dataSharingEnabledProvider"
  }'
```